**Inherited systems and the agency backlog**

Anthropic's page for its webinar "Claude Code for State and Local Governments" describes a staffing problem that is really a knowledge problem. Agencies have plenty of engineering to do, the page argues, but too few engineers who understand the software handed down to them. It points to tax and DMV systems whose original authors retired "two budget cycles ago," to permitting built on aging .NET, and to benefits eligibility written in COBOL.

Two consequences follow in Anthropic's account. The first is risk: each mandated rule change to a legacy system is hazardous because nobody is sure what else the change touches. The second is delay. The teams that maintain the old systems are also responsible for new digital services, such as online applications, status portals and public dashboards. Those projects wait in the backlog while the legacy estate, meaning the agency's collection of older systems, takes up every available hour.

Anthropic offers Claude Code as help with both. Claude Code is the company's agentic coding tool. It runs in a developer's terminal and operates directly on the repository that the developer has in front of them. According to Anthropic, it handles multi-step engineering work of the kind that normally takes a sprint. The company lists four such jobs: reading an undocumented system and explaining it, generating the tests that are missing, making a targeted change with confidence, and scaffolding a new service end-to-end. The first three concern systems that already exist, and the fourth concerns services still to be built.